To learn when a Claude Managed Agents event actually happened, read `created_at` in the webhook payload, for example `"created_at": "2026-03-18T14:05:22Z"`. A second time value travels with the request and serves another purpose. It is renewed on every delivery attempt, which lets retried requests pass the SDK check that turns away payloads older than about five minutes. That per-attempt value is the `webhook-timestamp` header, and it is the wrong basis for dating an event.